**Same route shape, different audit class: workspaces and agents**

Workspaces and the agents of Claude Managed Agents have parallel routes on Claude Platform on AWS. Setting them side by side separates two questions: which AWS IAM action a route requires, and how CloudTrail classifies the call.

| Operation | Workspace | Agent |
| --- | --- | --- |
| Create | `CreateWorkspace` | `CreateAgent` |
| Modify | `UpdateWorkspace` | `UpdateAgent` |
| Archive | `ArchiveWorkspace` | `ArchiveAgent` |
| CloudTrail event type | Management | Data |

All six operations use the `POST` method, so the path tells them apart. A `POST` to the collection creates. A `POST` to the ID route, `/v1/organizations/workspaces/{id}` or `/v1/agents/{id}`, updates, and the `Create` action does not authorize it. The rule extends to `POST /v1/user_profiles/{id}`, which needs `UpdateUserProfile`, and to `POST /v1/organizations/external_keys/{id}`, which needs `UpdateKey`. Archiving appends a segment, as in `POST /v1/organizations/workspaces/{id}/archive` and `POST /v1/agents/{id}/archive`, and has an action of its own, so an `Update` grant does not include it.

The audit class follows the resource in these examples. Management events are control-plane operations, and they include the workspace, external key and telemetry destination routes under `/v1/organizations/` and the `/v1/compliance/` routes. Data events are high-volume data-plane operations, and they include `/v1/messages`, batches, `/v1/models`, `/v1/files`, `/v1/skills`, `/v1/user_profiles`, `/v1/agents` and `/v1/sessions`. Hence `UpdateKey` is a Management event while `UpdateUserProfile` is a Data event.

Prefixes alone can mislead. Usage and cost actions are Data events although their routes begin with `/v1/organizations/`, and vault and webhook actions are Management events because those resources hold secrets.